With few materials to learn from, the skills in Anthropic's law-student plugin still run, but their output is thinner. Outlines get built without knowledge of the student's own format, exam forecasts rest on little signal about the student's professors, and IRAC essay grading proceeds without knowing how the student writes. These three warnings are spelled out in the LIMITED DATA note, which the `cold-start-interview` skill in the claude-for-legal repository writes into the practice profile when fewer than 10 materials were shared.